**Inside the sandbox, how is my tool invoked? Keyword arguments, like `query_database(sql=...)`?**

The input is passed as a single dict, and the call is awaited. In programmatic tool calling on the Claude API, where Claude writes code that calls your tools from a code execution container, a call in Claude's Python looks like this:

```python
rows = json.loads(await query_database({"sql": "<sql>"}))
```

The function carries your tool's name, the dict holds the tool's input, and the value that comes back is the result string your client sent. When that string is JSON, `json.loads(...)` turns it into rows. Describe the output format in the tool's description: if it says the tool returns JSON, a supported model such as Claude Opus 5.6 attempts to deserialize the result in code. The feature requires code execution version `code_execution_20260120` or later.